An engineering manager sees Claude's pull request reviews stop during a busy sprint. On the newest pull request, Claude left a comment that includes the words "has reached its monthly code review spending cap". He needs to know whether to wait or escalate.

That wording comes from Code Review in Claude Code, inside a comment that begins with "⚠️ Code review skipped". It means the monthly spend limit for Code Review was reached. If nobody acts, reviews resume at the start of the next billing period. To get them sooner, the manager asks an Owner to raise the limit. Once the budget is restored, someone with write access comments `@claude review` on a skipped pull request to get the review it missed.